**`failed` or `needs-auth`: check before trusting the result**

`failed` and `needs-auth` are Model Context Protocol (MCP) server statuses in the Claude Agent SDK that call for a look at the error before you trust the agent's result. An MCP server supplies external tools, such as a tool for listing GitHub issues. When that server is unavailable, Claude can fall back to built-in tools, so the result may not have come from the server you configured.